**Per-message effort on Google Cloud**

Per-message effort, the beta feature for changing effort on later turns of a conversation, became available on Google Cloud on September 3, 2026. The models covered were Claude Fable 5.1, Claude Mythos 5.1, and Claude Opus 5. Google Cloud used the same beta header as the Claude API: `mid-conversation-output-config-2026-07-01`.